# OneLogin as an identity provider for Claude

Single sign-on (SSO) lets people log in to Claude through their organization's identity provider. OneLogin can fill that role for three kinds of Claude organization: Team plans, Enterprise plans, and Console organizations that have a parent organization.

SSO and provisioning have different reach. SCIM provisioning, in which OneLogin creates, updates and deletes users in Claude, is available only on Enterprise plans and eligible Console organizations. A Team plan can still sign in through OneLogin, but it skips the SCIM step and can use JIT (just-in-time) provisioning instead.

## What must be in place first

Three conditions come before any configuration:

- **A sufficient role in Claude.** On Team and Enterprise plans this is Owner or Primary Owner. In a Console organization it is Admin.
- **A sufficient role in OneLogin.** The setup requires Super User access.
- **A verified domain.** The domain must already be verified in the Claude organization's settings.

## Where the configuration values come from

OneLogin needs several values from the Claude side: the Audience (Entity ID), the ACS URL and, where SCIM applies, the SCIM credentials. All of them are provided in the WorkOS setup flow inside the organization's settings. They are not obtained by contacting Support.

The order of work follows from this. An administrator starts the SSO setup flow in the Claude organization's settings before touching OneLogin, then keeps that flow open next to the OneLogin Admin portal and moves between the two windows as the configuration proceeds.